Every time Amara's editing tool for a newsroom refreshes its agent's plugins, it resends a list of all the folders attached since the session began. She wrote a small tracker to remember them, fearing that a refresh would drop any folder left out.

After a folder is added, resending it is unnecessary. In the TypeScript Agent SDK, a folder added through the `addPlugins` option of `reloadPlugins()` remains part of the session. A later `reloadPlugins()` call makes Claude Code reload it together with the other plugins, without listing it again.

```typescript
// q is the running query
await q.reloadPlugins({
  addPlugins: [{ type: "local", path: "/srv/newsroom/plugins/style-desk" }]
});

// Later: style-desk reloads with the rest
await q.reloadPlugins();
```

If the first call rejects or resolves with `held: true`, the folder wasn't added and must be passed again. `addPlugins` requires Agent SDK v0.3.301 and Claude Code v2.1.301, or later versions.